**Claude Tag's sender check when a second Claude organization is in the Grid**

Claude Tag narrows whom it serves in a Slack Enterprise Grid channel shared with an unpaired workspace once another Claude organization is paired to some workspace in the Grid. It doesn't act for people outside your paired workspaces, or for people whose home workspace (the one Slack lists on their account) is paired to the other organization. Those senders can get a notice visible only to them. Even members of your paired workspaces can be refused, so have them use a channel that belongs to a single workspace.